A chat widget on a travel site prints text as it streams in. Its developer wrote cleanup code that wipes the bubble and opens a new connection whenever a model declines halfway through an itinerary.

Server-side fallback, a Claude API beta enabled with `server-side-fallback-2026-07-01`, retries a refusal on another model over the same stream. Nothing the widget has already received is withdrawn, so when a fallback runs, the text on screen can stay and no reconnection is needed.

The stream handler does need to recognize the handover marker, a `fallback` content block. It arrives as just two events, a `content_block_start` and a `content_block_stop`, with no deltas between them. A handler that waits for delta events to fill in every block will see none for this one, so it should expect only the start and stop.